A Developer API key, or a token with the `workspace:developer` scope, is what authenticates calls to `/v1/user_profiles` on the Claude API. These endpoints create the profiles that tie requests to end customers. The credential has to come from a person or a service account whose role is developer or higher. User profiles are a separate API from the Admin API, and an Admin API key is not accepted for them.